`"enabled": true`, written inside `default_config`, switches on the tools of the `agent_toolset_20260401` toolset by default. This toolset is the set of built-in tools for agents in Claude Managed Agents (beta `managed-agents-2026-04-01`), and `default_config` holds its toolset-wide settings. With the default on, the `configs` array beside it has to name only the tools that should be off.

```json
{
  "type": "agent_toolset_20260401",
  "default_config": { "enabled": true },
  "configs": [
    { "name": "bash", "enabled": false },
    { "name": "web_fetch", "enabled": false },
    { "name": "web_search", "enabled": false }
  ]
}
```